A cursor that only advances will step past an attestation change that turns up in the Compliance API Activity Feed behind it. Reading every activity type offers no protection, because the gap comes from timing: Security posture activities, which record changes to a person's statement about a security control, can become queryable late while keeping their earlier `created_at`. Anthropic's fix for filtered and whole-feed integrations alike is to add the 4-hour re-read, performed on each run, and the daily 15-day re-read, dropping any activity whose `id` is already stored.